**Session status missing when Claude Code runs in a tmux pane**

Your terminal can display whether Claude Code sessions are working, waiting, or done, yet a session launched in tmux shows no status. Turning on `allow-passthrough` won't fix it, even though that option helps desktop notifications reach the outer terminal. The reason is that Claude Code, when running within tmux, asks tmux rather than the outer terminal whether it supports the OSC 7501 Program Status Protocol. Launch the session outside tmux so the terminal's own support is what gets checked.